Tom, a paralegal at a manufacturer, has been asked to gather what the lawyer will need before a new dispute is logged. He wants to know which subjects will come up so that he can collect the answers once.

The `/matter-intake` skill, part of the litigation-legal plugin in Anthropic's claude-for-legal repository, runs one uniform intake for every new matter. It covers ten topics:

1. identification
2. conflicts check
3. source
4. risk triage
5. materiality
6. outside counsel
7. internal owners
8. legal hold
9. key dates
10. initial posture

Because the intake is uniform, Tom can prepare against the same ten headings whether the dispute is a contract claim, an employment matter or a regulatory one. The skill keeps the questions the same so that matters in the portfolio stay comparable.